**We're still on `claude-opus-4-7` and eyeing Fable or Mythos. Do we have to upgrade to use task budgets, and would switching families lose them?**

No upgrade is needed: `claude-opus-4-7` supports task budgets, the beta feature (header `task-budgets-2026-03-13`) that gives Claude an advisory token budget for a full agentic loop. The listed Fable and Mythos models support it too. Here is the full list by family:

- **Opus:** `claude-opus-4-7`, `claude-opus-4-8`, `claude-opus-5`, `claude-opus-5-5`, `claude-opus-5-6`
- **Sonnet:** `claude-sonnet-5-5`, `claude-sonnet-5-6`
- **Haiku:** `claude-haiku-5-5`
- **Fable:** `claude-fable-5`, `claude-fable-5-1`, `claude-fable-5-2`
- **Mythos:** `claude-mythos-5`, `claude-mythos-5-1`, `claude-mythos-5-2`, `claude-mythos-preview`

Check your target model ID against these entries before you switch.